An author who wants to call a new Agent Skill "Claude Meeting Notes" has three problems to fix: the capitals, the spaces and the word `claude`. That word is reserved, as is `anthropic`. Swapping spaces for underscores does not help, since only lowercase letters, numbers and hyphens are permitted. `meeting-notes` is valid, and so is `meeting-notes-2`. The result must also stay within 64 characters and include no XML tags. These limits govern the `name` field, which is required in the YAML frontmatter of the Skill's `SKILL.md` file.

```markdown
name: meeting-notes
```